Ravi has forty marketing staff to move onto their new permission set in Claude and doesn't want to edit forty people separately. His retail company has never tied Claude roles to its directory groups.

A Claude Enterprise organization that hasn't enabled group mappings migrates members to the "Custom" role with the bulk assignment tool:

1. Go to Organization settings > Members.
2. Use the Role and Group filters to select the members to migrate.
3. Click "Update # selected."
4. Under Action, select "Change role."
5. Under Role, select "Custom."
6. Click "Update members."

For a delegated administrator, changing member roles requires User Management set to Manage. Ravi should first confirm that each selected person is in a group assigned to a custom role, and leave out Owners and Admins unless he means to replace their access. He should not enable group mappings during this setup.